Microsoft Foundry comes in two hosting variants, and they differ in which models support interleaved thinking (thinking between tool calls) through the Messages API. Microsoft Foundry (hosted on Anthropic) covers more. It alone lists the Claude Fable and Claude Mythos models, Claude Opus 5.6, Claude Opus 4.7, Claude Opus 4.6 and Claude Sonnet 4.6, along with Claude Opus 4.5, which is in beta and interleaves only with the deprecated extended thinking. Microsoft Foundry (hosted on Azure) lists none of those models for the feature.